Yesterday a photo-printing company subscribed its alert URL to Anthropic's bucket notifications and marked the monitoring ticket done. One bucket had already been failing for days, and no alert about it came.

With organization webhooks (beta, Claude API), a bucket that failed before the events were added might never produce `external_storage.failed`. Anthropic doesn't report dropped or skipped events either, so webhooks need a catch-up routine beside them. Run it at a regular interval, such as once a day, and at three further moments:

- when event types are first added to an endpoint
- after an outage of the endpoint
- after an endpoint is turned back on

Each run first confirms that the endpoint's `state` is `enabled`. It then inspects the resources behind every event group in use: user profiles, encryption keys, or customer-owned storage. For this company, yesterday's change called for listing its buckets.